Expert feedback reaches an agent's next eval run as new test cases and rule fixes, which experts produce by reviewing transcripts stored in the observability platform. Those transcripts come from trials that the evaluation harness started in the runtime, using the test cases and an agent config, with tool calls routed through the gateway to a frozen data copy. The test cases themselves combine expert-written ones with closed cases loaded from that frozen copy into the test case schema. Anthropic traces this loop in "Don't let infrastructure slow down your agent build."